Three services make up a meal-kit company's backend, written in Python, TypeScript and Go, and each team wants to know how to set up a place where their Claude agent can keep user preferences between conversations.

That place is a Claude Managed Agents memory store (public beta), a workspace-scoped collection of small text documents that persists across sessions. The Python SDK creates one like this:

```python
store = client.beta.memory_stores.create(
    name="User Preferences",
    description="Per-user preferences and project context.",
)
print(store.id)  # memstore_01Hx...
```

The returned `store.id` is a `memstore_...` ID, which a session later references in its `resources[]`. In TypeScript the call is `client.beta.memoryStores.create({...})`, and in Go it is `client.Beta.MemoryStores.New(ctx, ...)`. The `description` is passed to the agent to tell it what the store contains, so it should be written for the model. If `client.beta.memory_stores` is missing in Python, upgrading to the latest SDK release fixes it.